Claude Code's built-in tools generally fall into five categories. File operations read files, edit code, create new files, and rename and reorganize. Search finds files by pattern, searches content with regex, and explores codebases. Execution runs shell commands, starts servers, runs tests, and uses git. Web searches the web, fetches documentation, and looks up error messages. The fifth category, code intelligence, requires code intelligence plugins. Beyond these primary capabilities, there are tools for spawning subagents, asking the user questions, and other orchestration tasks.